Marisol builds a study app for networking students on the Claude Messages API. When a streamed reply breaks off, her app sends the saved text back, asks Claude to continue, and glues the two pieces together with a space. A tester reports seeing "and distri butes" on screen.

Always adding a space is the bug. The right join depends on where the interruption fell:

- **Between two words**, a space is needed: "appears as" plus "a single" gives "appears as a single".
- **Inside a word**, nothing should be added: "and distri" plus "butes" gives "and distributes".

Splits inside a word happen because the text in one `content_block_delta` event, which carries a few words of the reply, can end partway through a word. Always adding nothing would fail too, since it produces "appears asa single". Resuming a reply this way works for text only, on Claude 4.6 and later models.